A Google Drive that has collected years of unsorted downloads, shared documents, old project folders and screenshots can be cleaned up without sorting every file by hand. The tool for this is Claude in Chrome, the browser extension for paid Claude subscribers. Claude looks through the files, builds folders, puts files in them, and points out duplicate copies and old files. The Drive owner reviews those findings and approves the changes.